Official support for the Claude API in C# starts at package version 10. A team auditing its dependencies might see a reference at 3.X or lower and assume it already has Anthropic's library, yet those releases were the earlier community client built by tryAGI. The official Anthropic C# SDK is what NuGet carries under the name `Anthropic` from version 10 onward, and this command installs the package:

```bash
dotnet add package Anthropic
```